A library that is missing from the environment cannot be added mid-run when a Skill executes through the Claude API. Only dependencies that were configured in advance can be used. To find out whether a given package is among them, a developer consults the list in the code execution tool documentation. This rule, no runtime package installation, is one of the Claude API's constraints on Agent Skills, the modular bundles of instructions, scripts and templates that extend Claude.